**I have one service account's ID and no SDK. What HTTP request fetches just that account from the Claude Admin API?**

Send `GET` to `/v1/organizations/service_accounts/{service_account_id}` on `https://api.anthropic.com`, with your `svac_...` value in place of the placeholder. Updating the account uses the identical path with `POST`:

```
GET  /v1/organizations/service_accounts/svac_01ABCDEFabcdef0123456789XY
POST /v1/organizations/service_accounts/svac_01ABCDEFabcdef0123456789XY
```

This route belongs to Workload Identity Federation (WIF), where a service account is the non-human identity behind a federated token. Include the API version header and an OAuth bearer token with the `org:admin` scope on both requests. An Admin API key in `x-api-key` is not accepted here.